"Sources and audit" is one of the capabilities that Hebbia lists on the Claude Marketplace. According to that listing, every answer from Hebbia traces to its exact source, and the stated purpose is that the work holds up in front of clients and committees. Hebbia is a financial services AI platform for banking, investing, and advisory teams, and Claude powers its analysis.